Findings from a review agent arrive as free text, yet they end up in a log that other tools grep line by line. The Claude Cookbook's scheduled repository reviewer, built on the Python Claude Agent SDK, keeps every field on a single line by turning unprintable characters into spaces and collapsing runs of whitespace. Anything beyond 400 characters (`TEXT_LOG_CHARS = 400`) is cut off and marked with a trailing "...". The helper that performs these steps before logging is `clip()`.